Hiding the pull request or merge request badge in Claude Code's prompt footer also stops the check that the footer performs for it. Even after the change, a plain link to a pull request may appear in a session attached to from agent view, if that pull request is linked to the session. To turn off both the check and the badge, add `{"prStatusFooterEnabled": false}` to `~/.claude.json`.